`go install 'github.com/anthropics/anthropic-cli/v2/cmd/ant@latest'` is the Go install command for version 2.0.0 of Anthropic's `ant` CLI, the first release to use Claude API version `2026-10-21`. It replaces the earlier command:

```bash
# Before
go install 'github.com/anthropics/anthropic-cli/cmd/ant@latest'

# After
go install 'github.com/anthropics/anthropic-cli/v2/cmd/ant@latest'
```

The earlier path continues to install the latest v1 release and prints no error or warning. Only `go install` users have something to edit; the Homebrew command and the release downloads are unchanged.